`approve()` is not an SDK method. In PHP code for Claude Managed Agents (beta namespace) it is a function the developer writes, taking the paused tool-use event and deciding whether the call proceeds. Its body can put the question to a person or apply a rule of the developer's own. For a run with no one attending, it must lead to `deny`, and it should never approve every paused call. The snippet assumes PHP SDK 1.0.0+.

```php
ManagedAgentsUserToolConfirmationEventParams::with(
    result: approve($event) ? 'allow' : 'deny',
    toolUseID: $event->id,
);
```